**Whenever Claude stops halfway through a task in Slack, I assume everything is gone and start over from scratch. Is that the right habit?**

Usually it's unnecessary. When a Claude Tag session starts and then stops partway through, most of the messages it posts mean that the work is still there, and the same Slack thread picks up where it stopped. Repeated API server errors and API rate limits are examples: neither loses your work.

The exception is a disconnect. In that case, work that existed only on the machine running the session can be lost, so some of it may need redoing. Read the message Claude posted before you abandon the thread, because it tells you which situation you're in.